Helpdesk agent Sam gets asked daily whether staff should sign in to the analytics tool themselves or whether Claude connects them automatically. An administrator changed the setup last week, and nobody wrote down the result.

Sam's administrator can pull the latest `mcp_server_managed_auth_updated` activity for that MCP server from the Compliance API (`GET /v1/compliance/activities`). Two separate booleans describe the state after the change:

```json
{
  "managed_auth_enabled": true,
  "individual_auth_enabled": false
}
```

`managed_auth_enabled` says whether enterprise managed authorization (auto-connect) is enabled, so that members whose role permits it are authorized with an identity assertion issued on their behalf. `individual_auth_enabled` says whether members may authorize the server individually, through their own sign-in and consent. In this example, members with a permitting role are connected through managed authorization, and individual sign-in is not allowed. Both fields are null if no managed authorization settings remain.